**Q: My understanding is that when FDE App's "consult" component answers a question about the company, it points to the document the answer came from. Correct?**

Correct, according to the FDE App plugin's listing in the Claude marketplace. The listing says that consult "answers questions about the company from its saved library with the document cited". The saved library is the collection the answers are drawn from, and the citation identifies the document behind an answer. Answering questions is only part of the component's described role. The listing also says that consult advises on decisions, and that it maps, plans and scopes changes. Those last three verbs match the names of three other FDE App components: map, plan and scope. The consult entry introduces FDE App as a Forward Deployed Engineer for a company.